One case fails in the eval for a Claude-powered trading assistant, and only the final answer was saved. The developer cannot tell whether the system prompt or a price lookup caused it.

The `/claude-api build-eval` layout stores each case's full conversation in `traces/<id>_rep<k>.json`, named by case id and repetition. The file is a JSON list of `{role, content, thinking?, name?, attachments?}` turns, with the last three keys optional. `role` is one of `system`, `user`, `assistant`, `tool_call` or `tool_result`. A conversation without tool use looks like this:

```json
[
  {"role": "system", "content": "You are a helpful trading assistant."},
  {"role": "user", "content": "What do you help with?"},
  {"role": "assistant", "content": "I can look up stock quotes."}
]
```

With traces present, the report offers click-through from a score to the transcript, so the failing case can be audited turn by turn.